**Claude Office add-in: missing data after the September and October 2026 updates**

The Claude add-in for Microsoft Office (Claude for M365) had a reported issue on Windows. After the September and October 2026 Microsoft 365 updates on Windows, some users were missing their chat history and their uploaded skills in the add-in. Anthropic was working with Microsoft to solve the issue.